Three steps take an empty folder to a running PHP script that calls Claude: install, load, run. Loading is the line `require 'vendor/autoload.php';` inside `quickstart.php`, and running is `php quickstart.php` from the terminal. Installation comes first and uses Composer, which is asked for two packages in a single command. One is Guzzle 7, written as `guzzlehttp/guzzle:^7`. The other is the Anthropic PHP SDK itself, published under the name `anthropic-ai/sdk`.

```bash
composer require "anthropic-ai/sdk" "guzzlehttp/guzzle:^7"
php quickstart.php
```